The case-file prompt in the Claude Cookbook's batch conversion (August 9, 2026) replaces the sequencing that retrieval tools provided in an agent loop. For Claude Batch API requests, it lists the standard-investigation records first, then supplementary ones, and restates the system prompt's procedure as a reading order. It also declares the file complete and asks for exactly one terminal (decision) tool call. The closing text in Python:

```python
"The case file above is complete and there is no way to request more records. "
"Review the claim record, the policy, the claim history, and the fraud-indicator "
"score in that order, as the standard investigation requires, then decide per the "
"manual by calling exactly one terminal tool."
```